**The SDK retries failed Claude API requests for me, so I figured streaming errors get retried too. Why did my half-finished stream just raise?**

By the time a stream is under way, the Claude API has already answered with HTTP 200. It therefore reports a later problem as an error event, a message sent inside the stream itself. The SDK doesn't retry the request in that situation, so the error goes to your code.

In Python the event is raised as `anthropic.APIStatusError`, and its HTTP status is either the stream's 200 or missing. Check `e.type`, which holds `error.type`, to see what went wrong, for example `"overloaded_error"`. A request that fails before the stream starts behaves differently: it produces the ordinary errors by code, status or connection failure, after any SDK retries have failed.